Lift status answers from a ski resort's guest assistant are occasionally wrong, and the developer cannot tell which remote tool was called or whether it failed. The Go service logs only the final text, while the tools live on an MCP server.

The details are already in the response. With the MCP connector, a beta Claude API feature called through `client.Beta.Messages.New`, calls and results appear as blocks in `response.Content`. The Go SDK exposes them through a type switch:

```go
for _, block := range response.Content {
    switch b := block.AsAny().(type) {
    case anthropic.BetaMCPToolUseBlock:
        fmt.Println("call:", b.ServerName, b.Name, b.Input)
    case anthropic.BetaMCPToolResultBlock:
        fmt.Println("result:", b.IsError, b.JSON.Content.Raw())
    }
}
```

`BetaMCPToolUseBlock` gives the call's `ServerName`, `Name` and `Input`. `BetaMCPToolResultBlock` flags an error through `IsError`, and `b.JSON.Content.Raw()` returns the raw result for her log.